**Q: I'm an engineer, not a lawyer. Does the `/invention-intake` skill treat my memo any differently?**

Yes, at the end. The `/invention-intake` skill, part of the ip-legal plugin in Anthropic's claude-for-legal GitHub repository, runs a first-pass screen on an invention disclosure and writes an invention screen memo. It includes a step called the non-lawyer gate: when the user's role is non-lawyer, the skill tells Claude to close that memo with a fixed notice. Having a lawyer you can call does not switch the gate off, because it applies to non-lawyers "with or without attorney access." The notice explains what the memo is, who makes the filing decision, and whom to take the memo to next.